An intern at an estate agency is wiring up the button that lets buyers enter a live house viewing. She knows several things must happen on click but not their order.

The Zoom plugin for Claude (anthropics/knowledge-work-plugins) gives the order in its Vue 3 example for the Zoom Video SDK. First, `join` is awaited with the topic, signature and user name, which arrive as component props. Next, `getMediaStream()` supplies the stream; the plugin's framework-integrations guide says to call it only after `join()`. Then the `isJoined` flag becomes true, which switches the template from the join button to the call view. Last, `updateParticipants()` refreshes the participants list through `getAllUser()`.

```typescript
const joinSession = async () => {
  if (!client.value) return;

  await client.value.join(props.topic, props.signature, props.userName);
  stream.value = client.value.getMediaStream();
  isJoined.value = true;
  updateParticipants();
};
```